The "someone else" role in the law-student plugin (Anthropic's claude-for-legal repository) covers users who are neither enrolled law students nor graduates studying for the bar. They can use every feature, including drilling, outlines, writing practice and exam forecasts, the same way a student would. The cold-start-interview skill changes two things for them. Claude is to frame outputs as study material and not legal advice, because "Learning doctrine is not the same as applying it to your own situation." Claude is also to pause if the user appears to have shifted from study into a real matter.